A developer inherits two neglected scripts at a small publisher. One tags manuscripts with an Opus model older than Claude Opus 4.1, and the other writes blurbs with a Sonnet model older than Claude Sonnet 5. She wants both on Claude Opus 5.6, but neither model appears under **Migrating from** in the Claude Opus 5.6 migration guide.

Each case has its own route. For the tagging script, she selects Claude Opus 4.1 and uses its changes and checklist, which serve any earlier Opus model. Among those changes, thinking is always on with Claude Opus 5.6, and it rejects thinking budgets, sampling parameters and prefill.

The blurb script takes an extra stage. Code on a Sonnet model before Claude Sonnet 5 should first follow the Claude Sonnet migration guide.